MongoDB Atlas (Managed MCP) is a plugin listed in the Claude marketplace. It connects to MongoDB Atlas clusters and to nothing else, and it makes that connection only through the Atlas Managed MCP Server. Two situations fall outside its scope: running a MongoDB deployment other than Atlas, and wanting to run a local MongoDB MCP Server. In either case, its listing says to install a separate plugin, MongoDB (Self-Managed MCP), instead.